**Reading why a Managed Agents session stopped and how it was graded**

Five outcome results can come back when Claude Managed Agents evaluates a run: `satisfied`, `needs_revision`, `max_iterations_reached`, `failed` and `interrupted`, each delivered with an explanation in the `span.outcome_evaluation_end` event. A different question is why the session went idle. It may have finished (`end_turn`), be waiting for an answer (`requires_action`), or have hit its budget (`budget_reached`). In the last case it resumes only after the budget is raised or removed; a budget's amount is in cents, so "500" is $5. These three values are the `stop_reason` on `session.status_idle`.